Located at https://claude.ai/analytics/activity, the Analytics dashboard presents engagement and adoption data within claude.ai itself. It is the in-product alternative to the Claude Enterprise Analytics API, which delivers engagement and adoption data programmatically to Claude Enterprise organizations. Use the dashboard to view the data on screen and the API to fetch it from code.